Auto mode is the Claude Code permission mode for hands-off work: a classifier model reviews actions instead of you. Start it with:

```bash
claude --permission-mode auto
```

Isolation isn't required, although a sandbox or container adds defense in depth. Two conditions apply. The session needs a supported model, and your organization has the ability to turn auto mode off.